Claude Tag, Claude's role as a member of a team's Slack workspace, includes access to tools. When Claude works in a Slack channel, it can use whichever tools are connected to that channel. A request tagged in the channel can therefore be handled with those connected tools as well as with what Claude has read in the channel itself.